**Why token counts differ from the text you see**

An empty string returned by the Messages API still comes with a non-zero `output_tokens` count. Requests are converted to a model-ready format and model output passes through a parsing stage, so visible content and counted tokens do not line up exactly. The counts matter because billing and rate limits on Anthropic's API are based on tokens. To get total input, add three fields: with 100 `input_tokens`, 2,000 `cache_creation_input_tokens` and 5,000 `cache_read_input_tokens`, the request used 7,100 input tokens. All of these fields belong to the `usage` object.